**`run_session_store_conformance` (Python Claude Agent SDK)**

`run_session_store_conformance`, imported from `claude_agent_sdk.testing`, runs the conformance suite for a custom `SessionStore`, an adapter that mirrors session transcripts to your own backend. It takes a zero-argument factory and calls that factory once per contract to build a fresh store. To run it with pytest, install pytest first, then await the function inside an async test marked `@pytest.mark.anyio`.

```bash
pip install pytest
```

```python
import pytest
from claude_agent_sdk.testing import run_session_store_conformance


@pytest.mark.anyio
async def test_my_store_conformance():
    await run_session_store_conformance(MyRedisStore)
```

Here `MyRedisStore` is your adapter class, and passing it directly works when its constructor takes no arguments.